**Q: Has anyone actually measured what happens when you drop a forced-reasoning ritual from a Claude API prompt?**

Yes, in one measured two-cell ablation comparing a cleaned opener with the same opener plus the ritual. The two versions landed within 2% of each other on cost and tied exactly on the quality gate being held. The ritual was judged dead weight, with two limits on that verdict. It holds only at the scale the test could detect. Also, a partial-credit diagnostic did move between the cells, which shows that "tied" depends on the metric: equal on the gate, different on the finer measure. This is one case, so repeat the ablation on your own eval and state which metric tied.